**I've been reading about the toml migration in the code-migration-kit repo. My guess is they stress-tested on a file that only touched well-established rules, to get a clean baseline. Is that right?**

No, it was the opposite. In the run1-toml dogfood of Anthropic's `code-migration-kit-with-claude-code`, which migrated toml 0.10.2 from Python to TypeScript, one reason encoder.py was chosen as the stress-test file was that it exercised amendment A1. That amendment concerns the InlineTableDict sentinel, found at encoder.py line 227, and `selection.md` calls it the "newest, least-tested rule". The file earned its score partly because it put pressure on the migration rule that had been tested least.